An overview of submitted Claude API Message Batches, such as a small maintenance script that gathers their IDs, starts from a listing and not from one known batch. The Ruby SDK handles this with two chained calls. Ask the batches resource for its `list`, then walk through it with `auto_paging_each`, written in full as `client.messages.batches.list.auto_paging_each`.

```ruby
ids = []
client.messages.batches.list.auto_paging_each { |batch| ids << batch.id }
```